**Timeline: Nomura Research Institute from think tank to generative AI**

This timeline follows Anthropic's case study on Nomura Research Institute (NRI), a Japanese consulting and IT solutions firm that uses Claude in Amazon Bedrock.

- **1965.** The original Nomura Research Institute is established as Japan's first private think tank.
- **The merger.** Today's NRI was formed when that think tank merged with Nomura Computer Systems, the company that introduced Japan's first commercial computers.
- **More than two decades of language research.** For over 20 years, NRI has researched and developed natural language processing technologies in Japan for customer-facing services.
- **An AWS first.** The case study says that NRI became the first company in Japan to obtain the AWS Generative AI Competency, and describes it as the only one providing Gen AI-specific consulting and system integration services.
- **At the time of the case study.** NRI has nearly 60 years of history and four business segments: Consulting, Financial IT Solutions, Industrial IT Solutions and IT Platform Services. Japan faces a labor shortage, and Takahiko Inaba, NRI's Head of AI, said that generative AI "can automate routine tasks, enhance productivity of existing workers, and provide 24/7 customer service capabilities." In his view this directly supplements the country's workforce needs.
- **What NRI expects next.** The firm envisions AI adoption moving from basic information systems to business analytics and ultimately to company-wide productivity innovations. It anticipates specialized AI models for specific industries, including fine-tuned models and AI agents, as new business tools.